**`PreModelSwitch` and `PostModelSwitch`**

`PreModelSwitch` and `PostModelSwitch` are TypeScript-only hook events in the Claude Agent SDK. A `PreModelSwitch` callback runs on a requested model switch before it happens and can block it, for example to prevent switching to a specific model. A `PostModelSwitch` callback runs when the session's model changes, including through an automatic fallback, and can give Claude model-specific guidance for the new model.